Right before lunch, a developer working on a sheet-music practice coach created a Claude Platform organization, switched to the Verification Portal, and clicked **Refresh** on the company's linked cloud account. The portal answered: “No Claude Platform organization was found for this account”. Her first thought was to start the whole setup over.

A short wait is the better move. When the Claude Platform organization was created recently, **Refresh** may not find it immediately, and the fix is to click **Refresh** again in a few minutes. Hers was brand new, so she left the setup alone and came back after eating.

That advice holds only for a recently created organization. If hers had existed for a long time, waiting would not be the stated remedy. She could then contact her Anthropic account team or Anthropic support with the organization's name, the account's ID, and the exact message.